# Reference card: Managed Agents SDK verbs beyond create, retrieve, update and list

Most resources in the beta Claude Managed Agents SDK use a familiar set of verbs. This card collects the ones that belong to only one or two resources. Python and TypeScript paths start with `client.beta.`, and Go paths start with `client.Beta.`.

**`add`** belongs to session resources and takes the place of `create`. The full set is `sessions.resources.add`, `retrieve`, `update`, `list` and `delete`, and the Go name is `Sessions.Resources.Add`.

**`send` and `stream`** belong to session events, alongside `list`: `sessions.events.send` and `sessions.events.stream`. Go spells them `Sessions.Events.Send` and `Sessions.Events.StreamEvents`, never `Stream`.

**`pause`, `unpause` and `run`** belong to deployments, which also have `create`, `update` and `archive`. The separate resource `deployment_runs` (`deploymentRuns` in TypeScript) has just `list` and `retrieve`. The Go names for both resources are not yet documented, so check the SDK repository.

**`poller`, `stats` and `stop`** apply to self-hosted environments. In Python and TypeScript they live under `environments.work`, for example `client.beta.environments.work.stats`.

**`mcp_oauth_validate`** belongs to credentials, which are nested under vaults as `vaults.credentials`. It is the seventh method after `create`, `retrieve`, `update`, `list`, `delete` and `archive`. In Go it is `Vaults.Credentials.McpOauthValidate`.

**`redact`** belongs to memory versions. `memory_stores.memory_versions` offers only `list`, `retrieve` and `redact` (Go: `MemoryStores.MemoryVersions.List`, `Get`, `Redact`), so a version can be neither deleted nor archived. The memories themselves, at `memory_stores.memories`, have `create`, `retrieve`, `update`, `list` and `delete`.